**Common Issues guide, Zoom plugin webhooks skill**

The "Common Issues" guide is a troubleshooting file in the webhooks skill of the Zoom plugin, a Claude plugin kept in the partner-built folder of Anthropic's knowledge-work-plugins GitHub repository. Its path is `partner-built/zoom-plugin/skills/webhooks/troubleshooting/common-issues.md`. It offers quick diagnostics for Zoom Webhooks integrations and covers three problems: signature verification that fails, timeouts that lead to retries and duplicate events, and URL validation that fails. Each entry lists causes or a symptom, followed by a fix.